A practitioner who needs to send a DMCA notice, answer a takedown that has arrived, or prepare a counter-notice uses the takedown skill of `ip-legal`, the IP Counsel Plugin in Anthropic's claude-for-legal repository. When the job is a cease-and-desist letter instead, whether drafting one or triaging one, it must pass through the practice's approval matrix before sending. That drafting, triage and routing is the work of the plugin's cease-desist skill.